A manager at a small landscaping firm tells a dozen people each week that he will get back to them: a supplier, two crew leads, several homeowners. He would like Claude to have a way to reach what he owes and to whom, along with his usual way of writing.

The Machine, a plugin in the Claude marketplace made by The Machine, is aimed at this kind of material. It connects Claude to the user's own Machine and comes with skills that, in the listing's words, "say when and how to use it." The listing names four areas: the user's to-dos, promises, people and how the user writes.

For the manager, those four areas correspond to his task list, the commitments he has made, the contacts he made them to, and his own writing style.